# Three views of headcount and the differences between them

Finance teams track a company's people in three places. The HRIS, or human resources information system, holds the roster. The budget holds the approved headcount plan. The general ledger (GL) holds payroll postings. Bringing these into agreement about who is on the books is the purpose of "Reconcile headcount," a Finance use case for Claude Cowork that Claude Academy rates at 10 minutes.

Claude can reach each view through a connector, and the user adds one for every tool Claude should work with. The roster comes from Gusto, which provides active people by cost center, employment type, and start date. Payroll comes from NetSuite, where Claude reads the period's GL postings by cost center. For the plan, an optional Google Drive connector reads the approved version from the planning folder kept by FP&A (financial planning and analysis). Permissions and access remain under the user's control.

Four kinds of difference matter to business partners:

1. **Hired-not-planned:** unplanned hires.
2. **Open reqs:** budgeted heads that are still open.
3. **Ghost roster:** roster entries with no payroll.
4. **Miscoded contractors:** contractors coded as full-time-equivalent employees.

A prompt that spells out these four categories gets back a reconciliation whose differences are already tagged.

The arrangement of the result matters as well. Asking Claude to write the reconciliation by cost center makes it roll up along the same lines on which budget owners are held accountable, so the output can be forwarded to them as it stands.